A startup's head of finance is asked how a valuation model gets from sales to after-tax operating profit, and whether costs are tied to sales or to gross profit.

The income statement template in the dcf-model skill of Anthropic's financial-services repository, which guides Claude's discounted cash flow (DCF) models, runs from Revenue and Gross Profit through three operating expenses: S&M (sales and marketing), R&D, and G&A (general and administrative). Each is projected as a percentage of revenue; the skill lists basing them on gross profit as a common error. The 2024E column uses revenue in row 29:

```
S&M         =E29*0.15
R&D         =E29*0.12
G&A         =E29*0.08
Total OpEx  =E36+E37+E38
EBIT        =E33-E39
Taxes       =E41*$E$24
NOPAT       =E41-E43
```

EBIT is gross profit minus total OpEx, taxes are EBIT times the tax rate, and NOPAT (net operating profit after tax) is EBIT minus taxes.